Between one log query and the next, an incident-investigation agent for a hosting company needs to reason about what it just found. To get that on the Claude API, its authors once added `interleaved-thinking-2025-05-14` to the request's betas. They are now replacing the fixed thinking budget on Claude Opus 4.6 and ask whether the beta must come along.

It should be deleted. Thinking between tool calls is called interleaved thinking. Under extended thinking (`thinking.type` of `"enabled"` with `budget_tokens`) it needed a beta and worked only on certain models. Adaptive thinking includes it with no beta, so thinking between tool calls is always possible once the Python request has:

```python
thinking={"type": "adaptive"},
output_config={"effort": "high"},
```

Possible doesn't mean guaranteed at each step. In adaptive mode Claude Opus 4.6 thinks when the request calls for it, so the agent's code has to accept responses without a thinking block.